To get an encrypted database backup while upgrading self-hosted Claude Managed Agents on Docker Compose, work in the old release's Compose directory while the stack's database is still running. Only one placeholder needs editing: `<old-version>` becomes the number of the release you are upgrading from. Don't fill in the variables for the database user and name. With the public `age` key `cma-backup.agepub` in the current directory, the backup is `set -o pipefail` followed by `pg_dump` run through `docker compose exec`:

```bash
set -o pipefail
docker compose exec -T postgres sh -c 'pg_dump -U "$POSTGRES_USER" -d "$POSTGRES_DB" -Fc' \
 | age -r "$(cat cma-backup.agepub)" -o cma_server-<old-version>.dump.age
```